User consent is a security mitigation in MCP Apps, the optional Model Context Protocol (MCP) extension that lets servers deliver interactive interfaces. It means that hosts can require explicit approval for tool calls initiated by the UI. SEP-1865, created on 2025-11-21, worded this as something hosts can do, and proposed it because UI content may come from potentially untrusted MCP servers. The proposal is Final and preserves the design as accepted, without later changes to the protocol.